Sometimes a developer wants to ask Claude for help on demand from a GitHub thread, and sometimes the work should start without anyone asking. For on-demand help, tag `@claude` in an issue comment or pull request comment, and Claude can examine the code, make changes, and push commits. For unattended work, give a prompt that runs automatically when a GitHub event occurs; any GitHub event qualifies. Both modes belong to the Claude Code GitHub Action, `claude-code-action`.